The command-development skill in the plugin-dev plugin lists fixes for failing bash execution and failing file references in Claude Code slash commands. If inline bash fails, the author should check that `allowed-tools` includes Bash, verify the command syntax inside the backticks, test the command in a terminal first, and check for required permissions. If an `@` file reference fails, the author should verify the `@` syntax, confirm the file path is valid, ensure the Read tool is allowed, and use absolute or project-relative paths.